A translation agency's developer has moved a glossary service off the public internet and behind the company firewall. She wonders how much of her Messages API code must be rewritten so Claude can still look up terms.

With an MCP tunnel on Claude Platform (research preview), only the address changes. The tunnel links a workspace to private Model Context Protocol (MCP) servers, and the request body and `anthropic-beta` header keep the standard MCP connector format. The server is listed in `mcp_servers` like any remote MCP server, and `url` is the single tunnel-specific value. Its host has the form `<subdomain>.<your-tunnel-domain>`. In Python:

```python
mcp_servers=[
    {
        "type": "url",
        "url": "https://glossary.YOUR_TUNNEL_DOMAIN_HERE/mcp",
        "name": "glossary",
    }
],
```

Here `glossary` is the subdomain that the proxy routes to the server. The `/mcp` path is whatever that server expects. She sends the request in the workspace where the tunnel was created.